**The DMCA counter-notice in the ip-legal takedown skill**

Anthropic's claude-for-legal repository contains the ip-legal plugin, whose takedown skill handles notices under §512 of the DMCA. One of its three modes, counter mode, is invoked like this:

```
/ip-legal:takedown --counter
```

The mode drafts a counter-notice under 17 U.S.C. §512(g)(3), the document that a subscriber whose content was removed submits to the service provider. Claude is told to confirm the predicate first, meaning the conditions that justify a counter-notice. It then drafts according to §512(g)(3) and runs a "loud gate", a prominent warning and checklist, before delivery.

The skill describes a counter-notice as the step before litigation. Removed content goes back up unless the original sender of the takedown sues within 10–14 business days, so the counter-notice puts the next decision in that sender's hands.

The statutory test, as the skill states it, is a good-faith belief that the material was removed by mistake or misidentification. The gate names four grounds for such a belief: the use is licensed, the use is fair use, the use is not actually infringing, or the sender doesn't own the work.

That belief is stated under penalty of perjury, and the gate warns, "The perjury statement is real." It adds that liability under §512(f) runs in both directions, reaching the people who send takedown notices and also the people who send counter-notices. A subscriber who responds to a takedown therefore takes on exposure of the same kind that the original sender took on.